**Q:** Coordinator sets `max_content_tokens` to 20000, roster agent sets 50000. Smallest wins? Multiagent session, Claude Managed Agents.

**A:** No, the roster agent uses its own 50000. Domain lists are combined across agents, but `max_content_tokens` (the `web_fetch` cap on fetched text entering context) and `user_location` (the `web_search` location setting) are not. They resolve by fallback: the agent's own value comes first, then the value of the agent that called it, then the coordinator's. To have the roster agent inherit 20000, leave the field off its `web_fetch` entry and make sure its caller doesn't set a different number. Roster entries written as `{"type": "self"}` follow the coordinator.